**Backlog triage: which automation requests can the Admin API fulfil?**

The platform team at a company with a Claude Enterprise (claude.ai) organization received six tickets. Each was checked against what Anthropic's Admin API offers that organization type, as opposed to Claude Console (Claude Platform).

**Ticket 1: script our spend limits.** Accepted. Spend limit endpoints are available to Claude Enterprise, and Claude Console organizations do not get them.

**Ticket 2: automate plugins, project tags and Claude Tag.** Accepted with a note. All three are Enterprise-only in the Admin API, and two of them, project tags and Claude Tag, are in beta.

**Ticket 3: work with Claude Academy enrollments.** Accepted pending one check. These are also limited to Claude Enterprise, and an organization with HIPAA readiness enabled is excluded. The assignee confirms the organization's setting first.

**Ticket 4: produce a monthly usage and cost report.** Accepted. Claude Enterprise has two routes, the Usage and Cost Analytics API and the Claude Enterprise Analytics API. A Claude Console organization would get these reports through the Usage and Cost Analytics API.

**Ticket 5: create workspaces and manage API keys.** Declined. Workspace, API key and rate limit endpoints serve Claude Console organizations and are not available to Claude Enterprise.

**Ticket 6: edit a custom role's permissions from a script.** Declined as written. A script can view what a role grants with `GET /v1/organizations/rbac_roles/{rbac_role_id}/permissions`, but the API changes neither custom roles nor their group attachments. The requester was pointed to claude.ai organization settings at https://claude.ai/admin-settings.